**What a `tool.check` hook returns**

A `tool.check` hook in a Claude Code mod decides a tool call by returning its own object, such as `{ decision: 'allow' }` or `{ decision: 'deny', reason }`; `ask` is also a valid decision. Returning what `await next(e)` gives, where `next` calls the next handler, leaves the decision alone. Two limits apply. In plan mode, for a call that isn't read-only, such as a file edit, the hook can tighten the decision from `next(e)` but can't loosen it. Some permission rules and `PreToolUse` hook decisions also can't be replaced by the hook's `allow`.